**The Task Loop in Claude Cowork**

Work handed to Claude Cowork moves through four stages. The user writes a prompt, answers the clarifying questions Claude raises, steers the task if it drifts, and reviews the finished deliverable. The closest analogy is a briefing given to a smart colleague who is about to disappear into an assignment and come back with something done. It resembles prompting a chatbot much less.

That difference changes where the effort goes. In a chat, the two sides collaborate as they go, and context shows up one turn at a time. When a task is delegated to Cowork, Claude leaves and returns with a completed artifact, so any gap in its understanding has to surface before the work begins. For this reason most non-trivial Cowork tasks open with a clarifying question or two. The questions are how Claude closes context gaps before committing to a direction, and they should be read as part of the work rather than as friction.

People used to chatbots notice that a Cowork prompt takes more effort to write, and they are right. The trade is that more of the back-and-forth happens at the start, before Claude begins, instead of being spread over five rounds of "actually, can you also..." requests afterward.

The end of the loop differs from chatting too. In Cowork the deliverable is the artifact, and the conversation is only the means of producing it. Claude makes changes to the files on the user's computer. When the task is done, the user can preview the finished file in the app or open it from the folder where it was saved, and then review it as they would a colleague's work.